To find the model ID recorded in an agent version, code that reads the Claude API's beta List Agent Versions response (Managed Agents) looks one level down. In the example response, `"claude-opus-5-5"` is the `id` inside an object that also holds `effort` as `{"type": "low"}`, `speed` as `"standard"` and an `inference_geo` field; that object is `model`. The value `{"type": "service_account"}` appears in a separate field of the version, named `execution_identity`.